**Q: Two causes, equal evidence. Root-cause-capa shows both rather than picking a winner, correct?**

Correct. In Anthropic's Claude for Manufacturing plugin, Step 4 of the root-cause-capa skill ranks candidate causal chains by evidential strength, and where two are supported equally it presents both. The skill treats a stated tie as a real finding, one that names the test that would settle it. Tied or not, every candidate also carries a *Confirm* test, saying what would confirm it, and a *Kill* test, saying what would rule it out. These sit on separate lines and are never merged into something like "confirm or kill by re-measuring".